**In round two of an MCP elicitation, do I resend the first answer as well? Our servers sit behind a load balancer, so the retry may land on a different instance.**

In the multi-round example of MCP SEP-2322 (Multi Round-Trip Requests, created 2026-02-03), the client doesn't resend it. The server encodes earlier answers into `requestState`, an opaque string the client echoes back, so they are available to whichever instance handles the next retry. After the user chose the resolution "Duplicate", the next retry holds just the new `duplicate_of` answer in `inputResponses`, plus the echoed state:

```json
"params": {
  "name": "update_work_item",
  "arguments": {
    "workItemId": 4522,
    "fields": { "System.State": "Resolved" }
  },
  "inputResponses": {
    "duplicate_of": { "action": "accept", "content": { "duplicateOfId": 4301 } }
  },
  "requestState": "eyJyZXNvbHV0aW9uIjoiRHVwbGljYXRlIn0..."
}
```

The SEP preserves the accepted design; the current specification is authoritative.